**Keeping a remote session export up to date**

*We export Claude Enterprise cloud sessions through the Compliance API. Is there a way to fetch only what's been active lately instead of everything each time?*

There is. Begin with one full listing in the default order, which is by `created_at`, newest first. After that, poll by activity:

```bash
curl --fail-with-body -sS -G \
  "https://api.anthropic.com/v1/compliance/apps/sessions/remote" \
  -H "x-api-key: $ANTHROPIC_COMPLIANCE_ACCESS_KEY" \
  -H "anthropic-version: 2026-10-21" \
  --data-urlencode "order_by=updated_at" \
  --data-urlencode "updated_at.gte=2026-12-03T08:00:00Z" \
  --data-urlencode "limit=500"
```

`updated_at.gt` works in place of `updated_at.gte`. For this endpoint, `updated_at` marks when the session's transcript last had activity. Results start with the least recently active session, and each entry has the same fields as in the default order. Expect that some returned sessions may have last been active a little before the time you supplied.